**Where each `handle_item` argument comes from: a Python argument trace**

A self-hosted environment in Claude Managed Agents runs tool calls on infrastructure you control, and it hands work to your process as work items in a queue. When a webhook wakes the worker, a Python coroutine claims items with the SDK's poller and services each one with `handle_item`. Both calls sit under `client.beta`.

```python
environment_key = os.environ["ANTHROPIC_ENVIRONMENT_KEY"]
environment_id = os.environ["ANTHROPIC_ENVIRONMENT_ID"]
client = anthropic.AsyncAnthropic(auth_token=environment_key)

async def drain() -> None:
    async for work in client.beta.environments.work.poller(
        environment_id=environment_id,
        environment_key=environment_key,
        block_ms=None,
        reclaim_older_than_ms=2000,
        drain=True,
        auto_stop=False,
    ):
        await client.beta.environments.work.worker(workdir="/workspace").handle_item(
            work_id=work.id,
            environment_id=environment_id,
            session_id=work.data.id,
            environment_key=environment_key,
            work_secret=work.secret,
        )
```

The five arguments of `handle_item` have two origins.

| Argument | Origin | Changes per item? |
|---|---|---|
| `environment_id` | `ANTHROPIC_ENVIRONMENT_ID` | No |
| `environment_key` | `ANTHROPIC_ENVIRONMENT_KEY` | No |
| `work_id` | `work.id` | Read from the item |
| `session_id` | `work.data.id` | Read from the item |
| `work_secret` | `work.secret` | Read from the item |

The process-level values are read once and reused. The environment key appears three times: as the client's `auth_token`, on the poller, and on `handle_item`. The environment ID appears twice, on the poller and on `handle_item`.

The item-level values are easy to confuse because two of them end in `.id`. The outer `work.id` identifies the work item, while the nested `work.data.id` identifies the session that the item belongs to. The Go SDK exposes the same data as `item.ID`, `item.Data.ID` and `item.Secret`, and carries the environment ID at `item.EnvironmentID`.

The last argument matters most for agents with memory. The work secret is what lets the worker mount a session's memory stores. A loop that leaves `work_secret` out makes sessions with memory stores fail at claim time, so the argument belongs in every call.